Jun works on a web app and brings a neighboring design-system folder into Claude Code with the `--add-dir` flag. That folder has its own written conventions in `CLAUDE.md`, yet they don't seem to be picked up, so Jun pastes them into the chat every morning.

This is the default behavior: additional directories do not load memory files. To change it, Jun sets `CLAUDE_CODE_ADDITIONAL_DIRECTORIES_CLAUDE_MD` to `1` under `env` in `~/.claude/settings.json`:

```json
{
  "env": {
    "CLAUDE_CODE_ADDITIONAL_DIRECTORIES_CLAUDE_MD": "1"
  }
}
```

Claude Code then loads these memory files from directories specified with `--add-dir`: `CLAUDE.md`, `.claude/CLAUDE.md`, `.claude/rules/*.md`, and `CLAUDE.local.md`. The design system's conventions arrive with the folder, and the daily pasting can stop.